# Code review: "Connect to Claude" links in an onboarding email

A vendor's MCP server runs at `https://mcp.example.com/`. It has been submitted to Anthropic's directory for Claude connectors but isn't approved yet, so for now customers add it by URL as a custom connector. The draft email contains three links:

```text
Directory: https://claude.ai/directory/connectors/example
Users:     https://claude.ai/customize/connectors?modal=add-connector&connectorName=Example&connectorUrl=https://mcp.example.com/
Owners:    https://claude.ai/customize/connectors?modal=add-custom-connector&connectorName=Example&connectorUrl=https%3A%2F%2Fmcp.example.com%2F
```

**General comment.** An onboarding email is a suitable place for these links, as are product docs and a **Connect to Claude** button. Directory connectors are shared by directory link, and custom connectors by install link or manual URL entry.

**Line 1: remove for now.** The shape `https://claude.ai/directory/connectors/SLUG` is right, but `example` is a guess. The slug is issued when the submission is approved, and the listing URL exists after publication. From then on the URL is permanent, the slug can't change, and the page shows the description and screenshots.

**Line 2: two fixes.** The `modal` parameter must be exactly `add-custom-connector`. The `connectorUrl` value has to be percent-encoded, which turns `https://mcp.example.com/` into `https%3A%2F%2Fmcp.example.com%2F`. The `connectorName` value is fine, since it is the display name shown to the user.

**Line 3: wrong path.** The parameters are correct, but an organization Owner who wants the org-wide connector dialog prefilled needs `admin-settings/connectors` in place of `customize/connectors`.

Revised links:

```text
Users:  https://claude.ai/customize/connectors?modal=add-custom-connector&connectorName=Example&connectorUrl=https%3A%2F%2Fmcp.example.com%2F
Owners: https://claude.ai/admin-settings/connectors?modal=add-custom-connector&connectorName=Example&connectorUrl=https%3A%2F%2Fmcp.example.com%2F
```